Entry bundles in the Access Transparency transparency log (beta) are runs of consecutive leaf entries, served by the Compliance API at `GET /v1/compliance/transparency_log/tile/entries/{index}`. They contain event plaintext, specifically the canonical bytes of each Access Transparency event. For that reason the whole transparency log surface, not only this endpoint, requires the Activity Feed's scope.